**Who should run the search?**

A public library's chat assistant searches the catalog before every message goes to Claude, even when a patron only says thanks. The developer wonders whether the lookup must always sit in her own code ahead of the model call.

Her design is a form of retrieval augmented generation (RAG), in which data is retrieved at runtime and passed into the model's context window. In RAG the model itself does not necessarily retrieve the data, so having the application search first is a valid arrangement.

A second arrangement exists as well. The model can do the retrieving through tool use combined with a retrieval function. On the Claude API, she would make her catalog search available as that function by way of tool use, so retrieval comes from the model's side and is no longer a fixed preliminary step.